**I assumed that telling @Claude "every Monday at 9am" means 9am where I'm sitting. A coworker says I have to spell out the timezone. Is she right?**

She is. Claude Tag schedules run in UTC, so a Slack message that sets up a recurring post should say which timezone the time refers to. Write "every Monday at 9am Eastern" instead of a bare "9am". For a weekly campaign metrics digest, which needs a data warehouse connection such as BigQuery or Snowflake, the full message looks like this:

```text
@Claude every Monday at 9am Eastern, post last week's campaign metrics as a chart: signups by campaign, week-over-week change, and a two-line note on anything unusual.
```